**Q: A colleague told me I can let the people I share a Claude smart report with see the attributed view just by flipping a switch in the share dialog. I don't have that option. Is she wrong?**

She left out a prerequisite. The optional "Allow attributed view for people you share with" toggle is offered both while you create a smart report and when you share one, but it is available only when the org-level "Allow attribution to individual users" toggle is on.

That org-level toggle is off by default on Claude Enterprise. An Owner or Primary Owner turns it on in Organization settings > Capabilities, in the Analytics section. It controls whether viewers can ever see who ran a session, and each reveal of names is logged. Smart reports should not be used to evaluate individual performance or make employment decisions.